# Breaking down time inside a single create-message call

A slow Messages API call that creates a message might have spent its time on the model or on a tool that the Claude API ran. OpenTelemetry tracing separates the two beneath the call's API span. Each use of an API-run server tool or MCP connector tool gets its own tool span, with a name such as `anthropic.tool_use web_search`. Each model request likewise gets a span, and its name is `anthropic.model_request`.